**Where the versions appear when listing an agent's versions on Amazon Bedrock**

After a call to `GET /anthropic/v1/agents/{agent_id}/versions` on Amazon Bedrock, a developer using Managed Agents (beta) in the Claude API reads the agent's versions from an array at the top level of the JSON response. The elements of that array have the type `BetaManagedAgentsBedrockAgentListItem`. In the List Agent Versions response, the array is under the key `data`, next to the pagination cursor `next_page`.